**Q: Once AI speeds up vulnerability discovery, where does the work pile up?**

In validation, according to Anthropic. Its November 30, 2026 announcement of Claude Mythos 5.2 in AWS GovCloud (US) states: "Validation is the new bottleneck." The reasoning is that Mythos can find vulnerabilities and draft fixes, while people who know their systems must verify those findings, decide what matters most and approve each fix. As the volume of findings grows, so does that human work. Anthropic advises IT leaders to plan to increase validation and remediation capacity as they speed up discovery.